**Q: I'm editing gap-tracker.yaml by hand. Which values are allowed for status and gap type, and what date goes in the due field?**

In the tracker schema defined by the gap-surfacer skill of the regulatory-legal plugin in Anthropic's claude-for-legal repository, the values are listed beside each field:

```yaml
gap_type: "partial"  # none | partial | full | new-policy | watch | comment-decision
due: 2026-06-01  # reg effective date, internal deadline, or comment deadline
status: "open"  # open | in-progress | closed | risk-accepted
```

So `status` has four values and `gap_type` has six. The `due` field can hold a regulation's effective date, an internal deadline or a comment deadline. For a `watch` entry, which tracks a forward-looking item that is not yet a final rule, it serves as a revisit date and not a compliance deadline.